**Q: I've worked with Zoom's APIs for a while but never Zoom Events. What can an app change once it has the sessions write scope?**

The scopes in question are `zoom_events_sessions:write` and `zoom_events_sessions:write:admin`, both described as "View and manage event session information". The Zoom plugin in Anthropic's knowledge-work-plugins repository lists eight APIs for each in its classic OAuth scopes reference. Three act on the session itself: Create a session, Update a session and Delete a session. Two handle reservations: Add session reservations and Delete session reservations. The remaining three are Create or update session polls, Create or update session interpreters and Update session livestream configuration.